**Q: My understanding is that a protocol drafted with Anthropic's clinical-trial-protocol skill gives sites 24 hours to record an adverse event. Is that right?**

Yes. Subsection 8.3.5 of the clinical-trial-protocol skill, in the anthropics/healthcare repository, sets the site's timeframe at 24 hours from becoming aware of an adverse event (AE). Every AE is written into the participant's medical record, which serves as source documentation, and is also entered in the electronic Case Report Form (eCRF).

Participants have a duty as well. They are instructed to report any new symptom, health problem or change in health status immediately, and they receive a wallet card with a contact number that is available 24/7. These provisions appear in a preliminary draft protocol, which is not FDA or IRB approval.